**A person's own profile ID on operator-paid requests (Claude Platform Linked billing, beta)**

An individual's user profile ID stays usable after your product adopts Linked billing, the beta feature that bills Claude API requests to a customer's Claude organization. You can go on sending it for requests that you, the operator, pay for. Only customer-paid requests need the ID of the customer's profile. The Python SDK call below omits `billing_policy`, so you pay and the beta header is optional. If Anthropic has limited your organization to billing customers, it is refused with `linked_billing_required`.

```python
message = client.messages.create(
    model="claude-opus-5-6",
    max_tokens=1024,
    messages=[{"role": "user", "content": "Hello, Claude"}],
    user_profile_id="uprof_01HV9Z",  # the person's own profile
)
```